A later knowledge cutoff at an unchanged price is what a developer gets by choosing Claude Sonnet 5.6 (October 2026) over Claude Sonnet 5.5 (June 2026). Both charge $2 / $10 per million input / output tokens, and both offer 1M tokens of context with 128K of synchronous output. The effort parameter's Claude API default moves from `high` on 5.5 to `medium` on 5.6. Adaptive thinking, where the model picks its own amount of thinking, is always on for Claude Sonnet 5.6 and is not marked that way for Claude Sonnet 5.5.